**Q: Say my agent is scheduled every 10 minutes on self-hosted Claude Managed Agents and the servers are swamped with people chatting. Do the runs pile up and all fire at once later?**

They don't pile up. When every server is busy, a scheduled run waits up to 30 minutes so that people's messages go first, and then it starts. A schedule that comes due several times during that wait runs once, so your 10-minute schedule produces a single run for the whole waiting period.

If busy servers delay runs often, add capacity in one of two ways: add a server, or raise `scheduler.max_concurrent_turns`.